The `/pre-meeting` skill in Anthropic's Claude for Financial Advisors plugin, which builds a prep document for a client review meeting, gives no legal advice. Estate and tax findings that turn up during preparation are flagged for the advisor to evaluate, along with the household's attorney or CPA where relevant. The skill does not act on those findings.